Feed and profile previews crop the cover of an Instagram Reel, and one skill in the Instagram Reels Skills - Automations.app plugin for Claude plans for that. Its job is to lay out a truthful, readable cover and a text hierarchy that hold up under current feed and profile preview cropping. The plugin's Claude marketplace listing names this skill reels-cover-frame.